Hunting through settings for a toggle that blocks tagged documents, an admin at a commercial bakery chain finds none and asks the developer where it is.

The blocking decision lives in the company's own code. Inference hooks, a Claude Enterprise feature, send what the organization chooses to check to its AI security server and wait for allow or deny. Microsoft Purview sensitivity label checks belong to the setup step called **Turn on file checks (beta)**. The developer first adds file rules to the server, including one rule that reads `file.sensitivity_labels.type` in each file frame, and only then is **Check files** turned on. Order matters, since a server not updated for file frames normally allows every file.

The field answers `found`, `unreadable`, `not_applicable` or `not_checked`. The bakery's policy decides the verdict for each, and it must cover `not_checked` and `unreadable`.